Figures like a 1.25x default cache write, a 2x write for the 1-hour cache duration, or a 50% batch discount on the Claude API reflect the moment they were written down. They may not match what is billed when an estimate is being prepared. Before working out the maximum saving that prompt caching or batch processing could deliver, check each of these factors against the live Pricing page. That check precedes the calculation of any savings ceiling.